# Review comments on a cost-reduction proposal

**Proposal under review:** cut Claude API spending by adding an orchestrator to the search agent and by keeping the coding agent on Claude Opus 4.8. An orchestrator is a model that hands subtasks to a worker model.

**Comment 1: the plan skips effort.** Effort is the setting that trades cost for intelligence within one model, and no `low` baseline appears in the proposal. Anthropic's DeepWideSearch runs, over 220 questions mixing many-row collection and multi-hop retrieval, are relevant here. An orchestrator with a Claude Sonnet 5 worker was matched by Claude Fable 5 at `low`, which cost 29% less. Time per problem at `low` was 4.5 minutes, down from 7.9 minutes at the default effort. Please add that configuration to the test.

**Comment 2: our search questions are described as hard.** Delegation did not pay on harder browsing work. Over the full BrowseComp set, Claude Fable 5 with no worker reached the orchestrator configuration's accuracy while costing 22% to 30% less. The proposal needs evidence that our workload behaves differently.

**Comment 3: staying on the older model may cost more.** On Anthropic's 478-problem SWE-bench Pro coding subset, Claude Opus 5 at `low` outscored Claude Opus 4.8 at its default. It did so for about 30% of Opus 4.8's cost per solved task.

**Comment 4: `low` changes token volume substantially.** The proposal assumes that an Opus model always consumes more than a Sonnet model. On the same subset, Claude Opus 5.5 at `low` did less work per task than Claude Sonnet 5.5 at its default, `high`. Its output tokens were a little over half of Sonnet 5.5's, and its cache reads (prompt content served from the prompt cache) were a little over a third.

**Requested change:** benchmark single-model `low` runs on our own tasks for both agents, then resubmit.